**Q: I'm new to this. I assumed I'd hand my Python function straight to Claude, but someone said I need to describe it instead. What does that description look like?**

They're right: you describe the tool with a dictionary. In the Claude Cookbook recipe "Using a calculator tool with Claude" (April 3, 2024, Python SDK), a tool for the Claude API has three keys: `name`, `description` and `input_schema`. The schema states which inputs the tool accepts:

```python
tools = [
    {
        "name": "calculator",
        "description": "A simple calculator that performs basic arithmetic operations.",
        "input_schema": {
            "type": "object",
            "properties": {
                "expression": {
                    "type": "string",
                    "description": "The mathematical expression to evaluate (e.g., '2 + 3 * 4').",
                }
            },
            "required": ["expression"],
        },
    }
]
```

This calculator takes one required property, `expression`, of type string. The function that does the arithmetic stays in your application.